**Q: In my Claude app's head-to-head eval, the baseline has nothing to be compared with. Do I leave its win column blank?**

Fill it in with the neutral value. In a pairwise eval, a judge model compares each variant's output with the baseline's output and picks the better one, and win rate is the comparative metric. The baseline's own rows should still carry that metric, for example:

```
win = 0.5
```

A blank is harmful because a primary metric that is missing on the reference variant breaks the eval report. Writing the neutral value on every baseline row keeps the metric present for the reference as well as for the variants judged against it.